**I signed up for Claude last year with my university email, and now the school has Claude for Education. Will my old chats move over automatically?**

They won't, because data can't be migrated between the two accounts. When you log in, you can choose between your previous account and the new university-sponsored Claude for Education account. If you want your old material available in the university account, there is a manual route: export the data from your existing account, then upload the conversation data, which is in JSON format, to the new account.